**Q: Doesn't /build-website in the SearchAtlas Toolkit just write a plan for a site that I then have to build myself?**

No. In the SearchAtlas Toolkit plugin on the Claude marketplace, `/build-website` generates a brand new marketing website. It works from data in a brand vault, which holds a brand's data in SearchAtlas, and it builds the site via SearchAtlas Website Studio. The command is guided end-to-end, beginning with brand intake and moving through market research, design selection and content generation. The planning command you may be thinking of is `/launch-website`, which plans a new-site launch with site architecture, per-page SEO briefs and tracking setup.